Three jobs fall under a single component in a Claude marketplace plugin: remaking a homepage or online shop, producing a landing page for a business, and building a website like one the user links. The component that covers them is named website-redesign, and it is included in the Website Redesign & Landing Page Design plugin.